**Briefing: the athenahealth (beta) connector for Claude**

athenahealth has a listing on the Claude marketplace, and the listing is labeled beta. Its headline reads "Your athenahealth records, securely connected to Claude." The integration links Claude to a person's own athenahealth medical record so that the person can better understand their health information. The link is made through a connector named the athenaPatient MCP connector.

*What it is for.* Three kinds of request are given as examples in the listing. A user can ask Claude to explain a lab result, to review what happened at a recent visit, or to create charts of lab values or vitals. Blood pressure and heart rate are the two vitals that the listing names.

*Where it stops.* According to the listing, Claude's role with this connector is to help a user understand records that already exist. The wording is: "it doesn't diagnose conditions or make clinical decisions, and always points you back to your care team for medical advice." An explanation of a lab result therefore falls inside the stated scope, while a diagnosis based on that result falls outside it.

*Who controls access.* The user decides what information Claude can access in the athenahealth record. That choice is not fixed at the moment of linking, because the listing states that the user can update the permission or revoke it at any time.